Giving a colleague access to a Claude Platform workspace means choosing which workspace, which organization member, and which workspace role, the role being what sets their permissions in that workspace. In the Claude Console these choices are made from the Members page (`platform.claude.com/settings/members`). The button labeled **Add to workspace** begins the process, and clicking **Add to workspace** again after the selections completes it.